# Forum answer: my new key is ignored on `AnthropicAwsClient`

**Question.** On the Anthropic C# SDK v13 (Claude API version `2026-10-21`), I copy my `AnthropicAwsClient` with `WithOptions` and set another `ApiKey`. Requests still use the first key. The same approach works on my plain `AnthropicClient`. Why?

**Answer.** Cloud platform clients keep the credentials they were built with. The AWS, Bedrock, Bedrock Mantle, Foundry and Google Cloud clients, along with `AnthropicVertexClient`, work out how to authenticate at build time, and most use the `Authorization` header for it. In the package releases that depend on v13, an `ApiKey` or `AuthToken` supplied through `WithOptions` is ignored. Build a second `AnthropicAwsClient` and put the other key in `ApiKey` on its `AwsClientOptions`.

Your plain client follows other rules:

- A credential in the `WithOptions` modifier (the function that adjusts the options for the copy) takes the place of the existing one, of any kind. Setting `AuthToken = token` there needs no `ApiKey = null`.
- A modifier without a credential leaves the copy with the original's credential, `BaseUrl` and `ExtraHeaders`. Returning new `ClientOptions` from the modifier doesn't discard them.
- Outside `WithOptions` there is no automatic replacement. Only one of `ApiKey`, `AuthToken` and `ClientOptions.Credentials` may hold a value, so in `ClientOptions` you built yourself, assign `null` to the old credential first.

A second value raises an `ArgumentException`:

```csharp
// Throws in v13
AnthropicClient client = new() { ApiKey = apiKey, AuthToken = token };

// Works
AnthropicClient client = new() { AuthToken = token };
```